`anthropic_beta_claude_tag_bundle_target`, a data source of the Anthropic Terraform provider that describes one Bundle attached to one Slack channel or workspace, has five read-only attributes. They are `created_at`, `id`, `slack_channel_id`, `slack_workspace_id` and `type`, and every one of them is a String. `created_at` holds the time the Bundle was attached, while `id` is the identifier of the attachment, called a Bundle Target.

```hcl
data.anthropic_beta_claude_tag_bundle_target.example.created_at
data.anthropic_beta_claude_tag_bundle_target.example.id
data.anthropic_beta_claude_tag_bundle_target.example.slack_channel_id
data.anthropic_beta_claude_tag_bundle_target.example.slack_workspace_id
data.anthropic_beta_claude_tag_bundle_target.example.type
```